**I've been experimenting with Claude Managed Agents and I'd like finer control over where `web_fetch` gets its allowed links. What lets me narrow that down, and when does it apply?**

The type to look at is `BetaManagedAgentsWebFetchURLSourcesParams` in the Claude Managed Agents beta API, which sets which sources contribute URLs the `web_fetch` tool may fetch. Its condition is that `web_fetch` is limited to URLs the conversation has already shown the model. Such a URL can come from a user message, a custom tool's result, or an earlier `web_search` or `web_fetch` result. Under that limit, each key of the object narrows one of those sources. Every key defaults to "all", so a key left out does not narrow its source. Setting all three keys to "none" is rejected.